**Checking that you understand a report Claude wrote**

Having a finished sales report is different from having absorbed it. Before an exec meeting, for example, a Claude.ai user can test their grasp of the analysis by continuing the conversation in which Claude produced the report. The questions can go beyond the figures to cover the trends, the forces behind them and why they matter. The technique is to ask Claude to quiz you on the findings the way a manager would.